The example car insurance interaction in Anthropic's customer support agent guide sets out the intended behavior of a Claude chatbot. Claude opens with a warm greeting. It answers questions about electric vehicle coverage accurately and provides links to sources. If the customer raises something unrelated to insurance or cars, Claude clarifies that it does not discuss unrelated topics and steers back to car insurance. Toward the end, it answers follow-up questions, guides the customer to the next steps in the insurance process, and closes the conversation.